**When a user has not granted an app shared access in Zoom**

If a Zoom user has not authorized shared access permissions for an app, the Zoom plugin's advice is to send that user to the support article "Allowing Apps Access to Shared Access Permissions" at https://support.zoom.us/hc/en-us/articles/4413265586189. The plugin's `common-errors.md`, in Anthropic's knowledge-work-plugins repository, identifies the situation by the Zoom REST API message "Authenticated user has not permitted access to the targeted resource." That message appears in a `403 Forbidden` response under Zoom error code `3001`.